**The life of one repository session, stage by stage**

A repository-backed session on self-hosted Claude Managed Agents passes through five stages, and each one asks something of the person running it.

**Stage 0: access.** Self-hosted Claude Managed Agents is available on request, and the request goes to your Anthropic account team.

**Stage 1: creation.** The request that creates the session carries a `github_repository` resource with two things in it: the repository's HTTPS URL and an access token. The name mentions GitHub, but the same resource type serves any Git host that your server allows. The session then starts with the repository cloned in its sandbox. Look at the list of committers before this stage, because anyone who can commit can instruct the agent through skills in the repository's `.claude/skills` directory.

**Stage 2: work.** The clone stays as it was unless the agent updates it. The server performs no refresh, so a fix that a colleague merges an hour into the session is absent from the sandbox until you tell the agent to fetch newer commits.

**Stage 3: push.** The agent needs a destination, and the prompt should supply it, as in "Push your changes to `agent/update-readme`." The server tells the agent which branches are allowed only after it has refused a push, so an agent without that instruction has no list to go by on its first attempt.

**Stage 4: confirmation.** Open the branch on the Git host and look for the commits before you count the work as saved. The server writes a `git push ref` log line, but its `outcome` can read `ok` for a push that the host turned down.